An inventory app opens a fresh agent session for every customer question, and each session uses lookup tools defined in the app's own code. The developer wants sessions to start faster and wonders whether she has to restructure those tools.

An upgrade addresses it. In the Claude Agent SDK for TypeScript, such tools live on an in-process MCP server created with `createSdkMcpServer`. Version 0.3.281 improved startup time for `query()` sessions with these servers by running their handshake inside the SDK. One side effect matters for her timing measurements: the `initialize` step may wait up to 250 ms for those servers.

The same version made two other speed improvements. The CLI began answering the host's initialize request before starting its background start-up work, and `sdk.mjs` shrank from 1.47 MB to 0.97 MB by no longer bundling unused dependencies.